Each time a new developer joins his group, Farid sends a chat message with a snippet to paste so that their Claude Code formats files and blocks risky commands like everyone else's. People miss the message, and setups drift apart.

Those automations are hooks, commands that Claude Code runs at specific points in its lifecycle, and they can travel with the code. Hooks configured in `.claude/settings.json` are project-level and can be checked into the repo. Once the file is there, the entire team gets the same hooks automatically.

Farid puts the hook configuration in the project's `.claude/settings.json` and commits that file. A teammate who wants to confirm the setup can run `/hooks` inside Claude Code, which opens a read-only list of the configured hooks.